**Briefing: the Dataproc plugin in the Claude marketplace**

Dataproc is one of the plugins listed in the Claude marketplace on claude.com. Its page is at `https://claude.com/marketplace/plugins/dataproc`, and the listing describes its purpose in a single sentence: "Manage Dataproc clusters and jobs." The stated scope therefore covers two kinds of object, clusters and jobs, both belonging to Dataproc.

The name appears at two levels. The plugin is the item that the marketplace lists and that a person adds to Claude. The connector is the component packaged inside it. Both are called Dataproc. Under the heading "What's included", the listing shows one entry, named Dataproc, whose type is given as "Connector".

That entry carries the label "Runs on your computer". The Dataproc connector runs on the machine of the person using the plugin.

The key details are these:

- **Listing:** Dataproc, a plugin in the Claude marketplace.
- **Stated job:** managing Dataproc clusters and jobs.
- **Contents:** one connector, also named Dataproc.
- **Where the connector runs:** on the user's computer.
- **How to add it:** the listing has an "Add to Claude" link, which opens in a new tab.